**What's the right way to take a repo out of a Claude Tag Bundle completely?**

*It's listed only under write access, so dropping it from `repositories` should be enough, right?*

Not always. In claude.ai, a person can grant one repository both write and read-only access, and a read shows such a repository only in the write access list. Remove it from `repositories` alone, and it then appears in `read_only_repositories`.

To remove both kinds of access, call Update Bundle Repositories with both lists and leave the repository out of each. Keep your other entries in those lists, since omitted entries are removed. Other Bundles and running sessions can still leave Claude with access. This applies to the Claude Tag API, a beta for Claude Enterprise organizations only.